**A teammate says going from Claude Opus 5.5 to Claude Opus 5.6 means redoing thinking, tool choice, and effort, like the older upgrades. True?**

No. The Claude Opus 5.5 checklist has no step for removing a thinking type, replacing forced tool use, or setting effort explicitly, and your thinking and tool choice settings carry over.

Spend the time on items that the Claude Opus 5.5 path does include, such as these three:

- On Amazon Bedrock, replace the `computer_20251124` tool with the computer use toolset.
- Check any request that asks for fast mode.
- Limit each batch request to 128,000 output tokens.

They aren't the whole list. Shared steps, such as keeping earlier turns unchanged and meeting the data retention requirement where it applies, also belong in your plan.